`fetch_firmware.py` is the script behind the Fetch firmware stage of m5-onboard, the M5Stack onboarding skill in Anthropic's cwc-makers plugin. It queries the M5Burner manifest API and downloads the appropriate UIFlow 2.0 binary, the firmware to be flashed, into the system temp directory. The download is cached between runs. Clearing the cache is safe at any time, since the script just downloads the binary again.